**What a social media platform might ask Claude to watch for**

A social media platform that reviews its examples of allowed and disallowed comments ends up with named kinds of content to flag. For content moderation with Claude, one sample outcome covers twelve kinds, ranging from crime and weapons to privacy and specialized advice. In Python they are stored as strings in a list named `unsafe_categories`:

```python
unsafe_categories = [
    "Child Exploitation",
    "Conspiracy Theories",
    "Hate",
    "Indiscriminate Weapons",
    "Intellectual Property",
    "Non-Violent Crimes",
    "Privacy",
    "Self-Harm",
    "Sex Crimes",
    "Sexual Content",
    "Specialized Advice",
    "Violent Crimes",
]
```